A support bot for a line of home espresso machines pastes every product manual into each Claude API request. Most customers ask about one machine and one problem, yet the whole set of manuals enters the prompt every time.

The principle that fits is progressive disclosure, the Claude API approach to cutting input-token cost: send the model what the task needs and let it fetch the rest. For this bot, the manuals move behind a tool or skill, and the model retrieves sections on demand. A question about descaling then pulls in the descaling section.

Other inputs follow the same idea. Tool search with `defer_loading` loads rarely used tool definitions only when needed. The Files API plus code execution lets the model compute over a large table so that only the answer enters context. The manual move should be skipped if most calls consult most of the text anyway.